**Three days with a broken customer-owned storage bucket, and only one `external_storage.failed` from Anthropic. Did my dedupe logic swallow the rest?**

One event is expected. While a bucket keeps failing Anthropic's daily check, later checks don't send `external_storage.failed` again, so silence on days two and three doesn't mean the bucket healed.

Your handler still has to tolerate odd sequences, because either storage event can be missed. You might receive `external_storage.failed` twice in a row, or `external_storage.recovered` with no failed event before it. Deduplicate on the event's `id`, which repeats when the same event is delivered again, and not on the bucket ID in `data.id`.

For the result of the latest check, get the bucket and read `status.healthy`. Organization webhooks are in beta on the Claude API.